"How many people could actually read this?" Priya asks herself while using Claude Code, signed in with her Claude Pro account, to refactor a hobby game she builds after work. She has opted to let her coding sessions help improve Claude and pictures them sitting in a folder open to a whole company.

The audience is much narrower than that. For Claude's consumer plans (Free, Pro, Max, and Claude Code used with those accounts), access to chats and coding sessions shared to help improve Claude is limited to a small number of personnel involved in model training. Those sessions are also de-linked from her user ID before any review. One exception is worth knowing: conversations flagged by Anthropic's safety classifiers may still be used to improve internal trust and safety models, detect harmful content, enforce policies, or advance safety research.